A 400 error on an OpenAI SDK request to Claude Mythos Preview, or to a Claude 4.7 or later model, can come from a sampling value under 1 in `temperature`. Leaving the field out is the fix on those models. In general, Anthropic's compatibility layer works with values from 0 through 1, and a higher number such as 1.5 is lowered to 1.